**Linking can succeed before charging is possible**

A customer whose Claude organization has no billing set up can still approve your app and complete the connection. Nothing about a successful code exchange guarantees that Anthropic can charge that organization yet. For products built on Linked billing (Claude Platform OAuth, beta), this decides the wording of the confirmation screen. Text such as "Billing is now on" may be false at that moment, while "Your Claude organization is linked" is accurate. The status to report is "linked."